A freelance developer is quoting a fixed price to add Claude account login to a dog-training school's booking system. The client asks two plain questions: will it keep working untouched, and what terms apply?

The honest answer starts with the feature's status. Signing in with Claude is a Beta Service, meaning prerelease software. Its endpoints, parameters, and behavior can change during the beta, so an integration built today can be affected later. It might not be suitable for production use, which the client should hear before relying on it for live bookings.

On terms, the service is provided under your agreement with Anthropic, such as the Commercial Terms of Service (`https://www.anthropic.com/legal/commercial-terms`), and under the Service Specific Terms (`https://www.anthropic.com/legal/service-specific-terms`). The freelancer can reflect the beta status in the quote by allowing time for later adjustments.